**Sorting failed cloud transcripts into two piles**

A nonprofit's developer collects transcripts of Claude sessions run in the cloud for a monthly volunteer-tools digest. The home-made rule is five retries for any miss, which wastes calls on some sessions and abandons others too soon.

When the Compliance API returns the 404 `Remote session not found.`, the list of remote sessions shows which action fits:

```text
GET /v1/compliance/apps/sessions/remote
```

The developer looks up the session ID there and reads its `status`.

- **Listed as `pending`:** the session has not started and has no transcript yet. Retry once it leaves that status.
- **No longer listed:** the session has been deleted, and its transcript is not retrievable.

This lookup replaces the fixed retry count. The same 404 also occurs when the session belongs to an organization the key cannot read.